Which worker should a dance studio's class-planning agent run on? The developer prefers a ready-made command over writing code, provided the agent's notes are kept the way she needs.

For self-hosted Claude Managed Agents (beta), the `ant` CLI worker mounts memory stores from version 1.33.0. It always applies the default memory settings: at least 15 seconds between syncs, and deletions `"enabled"`, which removes a memory from the store once a later sync confirms the file is gone. If that suits the studio, the CLI is enough.

Other behavior requires `EnvironmentWorker` from the Python, TypeScript or Go SDK. In Python its two options are `memory_sync_interval` and `memory_sync_deletions`. Set them in each place where the worker is constructed, and a webhook handler counts as such a place.